**Storing an OAuth credential for an MCP server with Terraform**

To keep an OAuth credential for an MCP server in a vault, a configuration may need the access token, a version number for that token, its expiry, the server's URL and refresh settings. The Anthropic Terraform provider maps these to `access_token_wo`, `access_token_wo_version`, `expires_at`, `mcp_server_url` and `refresh`. None of the five is required. Together they form the `mcp_oauth` block under `auth` in the `anthropic_beta_vault_credential` resource.

```terraform
auth = {
  mcp_oauth = {
    mcp_server_url          = "https://example-server.modelcontextprotocol.io/sse"
    access_token_wo         = "example_access_token"
    access_token_wo_version = 1
  }
}
```